# Anatomy of the Example MCP Server in the mcp-builder Python Guide

Anthropic's anthropics/skills repository contains a Python MCP Server Implementation Guide at `skills/mcp-builder/reference/python_mcp_server.md`. MCP stands for Model Context Protocol, and FastMCP is the high-level framework for building MCP servers in the official MCP Python SDK. The guide includes one complete server for a placeholder "Example" service, whose API URL is also a placeholder.

The file reads from top to bottom in this order: imports, the server object `mcp = FastMCP("example_mcp")`, constants such as `API_BASE_URL`, enums, Pydantic input models, shared utility functions, tool definitions, and a closing `if __name__ == "__main__": mcp.run()`.

The imports draw on five places: `typing`, `enum`, `httpx` for HTTP requests, `pydantic` and `mcp.server.fastmcp`.

```python
from typing import Optional, List, Dict, Any
from enum import Enum
import httpx
from pydantic import BaseModel, Field, field_validator, ConfigDict
from mcp.server.fastmcp import FastMCP
```

All four Pydantic names are used in the input model, `UserSearchInput`. It subclasses `BaseModel` and sets `model_config = ConfigDict(str_strip_whitespace=True, validate_assignment=True)`. Its fields are declared with `Field`. The `query` string is required and must be 2 to 200 characters long (`min_length=2`, `max_length=200`). The `limit` defaults to 20 and is bounded by `ge=1` and `le=100`. The `offset` defaults to 0 with `ge=0`. The `response_format` defaults to `ResponseFormat.MARKDOWN`, a member of the enum defined just above the model.

The remaining name, `field_validator`, adds a custom check. The decorator is stacked on `@classmethod`:

```python
@field_validator('query')
@classmethod
def validate_query(cls, v: str) -> str:
    if not v.strip():
        raise ValueError("Query cannot be empty or whitespace only")
    return v.strip()
```

When nothing remains after stripping, the method raises the error. In every other case it hands back the stripped string.